When a person has to own the wording being tuned, reviewing an edit only after it has run comes too late. While hill-climbing a Claude-powered app on an eval (one codebase change and one rerun per round), seeing the diff and answering yes or no first is the recommended arrangement for such artifacts, as it is for customer-facing copy and legal, medical or regulated content. The default arrangement applies the edit and leaves review for afterward. Whichever is chosen gets saved in the loop's state file, `_state.json`, as `approve_each_round`.